**Q: I maintain an MCP client that already handles roots and sampling. Honestly, removal sounds harsher than moving them to an extension. How is that supposed to be easier on me?**

The argument in SEP-2577 (created 2026-04-14) is about how much existing code has to change. Roots, Sampling and Logging are already implemented in many Model Context Protocol clients and servers. With deprecation followed by removal, your client can keep using them as-is through the transition period and then simply stop when the features are removed. Moving them to extensions would have meant retrofitting SDKs with the SEP-2133 rule that an extension is treated as absent unless provided. For that reason the proposal calls deprecate-then-remove the less disruptive path.